**Self-check: schema mismatches and the Claude SDK tool runner**

These questions concern the beta tool runner and the stop reason `schema_enforcement_failed`. Models later than Claude 5.5 can return it in the rare case that a response doesn't match your schema. The runner normally doesn't execute the tool calls of such a turn.

**1. A PHP loop adds every response to the history with `pushMessages()`. One response has the stop reason `schema_enforcement_failed`. What follows?**
The runner runs that turn's tool calls. In PHP and TypeScript, this happens when the failed turn is added as the last message through `pushMessages()` or `setMessagesParams()`. The turn has to be left out.

**2. A TypeScript agent has a tool that sends email, and `runToolsEagerly` is on. Can a message go out on a turn that later fails?**
Yes. With that option, named `run_tools_eagerly` in Python, a complete call can run before the turn stops. Tools with side effects call for leaving it off.

**3. The loop ended. How do you find out whether the output matched, and how do you try again?**
Read the stop reason of the final message. If it is `schema_enforcement_failed`, create a new runner that doesn't include the failed turn.

**4. A streamed run ended with an API error when its output didn't match the schema. Which default may be involved?**
Message threads. The runner uses a thread by default wherever the feature is available, and some streams there end with an API error in this rare case. You can also run the runner without a thread.